**I enabled a check in Inference hooks and tested five seconds later. No frame arrived. Broken?**

Probably just early. Inference hooks settings in Claude Enterprise need about a minute to reach every Anthropic server. That delay applies to toggling **Enforce verdicts**, toggling **Validate tool calls**, and changing any switch or value that controls what your AI security server checks, such as **Check files** (beta) or **Largest file size (MB)**.

One more detail applies to **Enforce verdicts**: requests that are already in flight when you change it complete under the old setting. Wait a minute, send a fresh request, and confirm that **Enforce verdicts** is on, since no check sends anything while it's off.